`programs` is an object in the example response of the Claude API's Get User Profile endpoint, which returns the record of an entity a platform serves. It contains two keys, `cyber` and `efs`. The `cyber` entry has `requirements`, `status` and `tiers`, and each of the tiers `a`, `b` and `c` has its own `status`. The `efs` entry is shown as null.

```json
"programs": {
  "cyber": {
    "requirements": null,
    "status": "active",
    "tiers": {
      "a": { "status": "inactive" },
      "b": { "status": "inactive" },
      "c": { "status": "inactive" }
    }
  },
  "efs": null
}
```